**What stop sequences are useful for**

Stop sequences, the strings that make Claude end its response as soon as it generates one of them, have three particular uses according to the Claude with Amazon Bedrock course on Claude Academy:

- They control the length of responses.
- They stop generation at natural breakpoints in structured output.
- They prevent Claude from continuing past specific markers or delimiters.

In each case Claude returns the text generated so far, without the stop sequence itself.